`updated_at` on the `anthropic_beta_claude_tag_slack_channel` data source, in the public beta Anthropic Terraform provider, is the time Claude Tag's record of the Slack channel last changed. It moves on every change to a setting. It can also move when something that no response holds changes, so a later value says to read the channel again and does not show that a setting changed. Attaching or detaching a Bundle does not by itself move it.

```hcl
output "updated_at" {
  value = data.anthropic_beta_claude_tag_slack_channel.example.updated_at
}
```